The QuickDesign UGC video pipeline tells Claude not to write camera-motion verbs in the prompts for its Seedance 2.0 reference-to-video segments. A segment prompt should describe the first-frame composition instead. When a segment is meant to match the natural framing of its reference image, the prompt should leave framing out entirely. The rule is one of the "What NOT to do" items in the QuickDesign skill's method for talking-avatar promo videos.